Should the piano go on the first truck or the second? A moving company's agent on the Claude API asked the customer in a chat message, then kept building the load plan on an assumption while the question sat unanswered. The crew later had to redo the list.

A dedicated tool lets the harness, the developer's code that handles Claude's tool calls, pause the agent for user input. Claude Code shows the pattern. It promotes question-asking to a tool, which renders as a modal, presents options and blocks the agent loop until the question is answered. The moving company's developer can define a similar tool with typed arguments for the question and its options. When Claude calls it, the harness shows the truck choices and holds the loop, and planning continues only after the customer has replied.